**We want session records in our own storage. Is that a toggle on the self-hosted sandbox?**

It's a separate offering. A self-hosted sandbox in Claude Managed Agents (beta) moves only the workspace where tools and code run. Keeping agents, sessions, and session history on your own infrastructure is what self-hosted Claude Managed Agents provides. With it you run the whole Managed Agents service, not only the sandboxes. To request access, contact your Anthropic account team.

Storing records yourself doesn't stop data from going to the model. By default, each model request still sends the conversation history and tool results to Anthropic, even when you run the full service.